**Porting a Claude token query to a cost query**

You have a working Python report on token usage and now want the same breakdown in dollars. In Claude Platform's Usage and Cost Analytics API (beta), the move is small: `GET /v1/organizations/analytics/usage` reports token counts by type, and `GET /v1/organizations/analytics/cost` accepts the same filters, dimensions, and time buckets.

```python
import anthropic

client = anthropic.Anthropic()
window = dict(
    starting_at="2026-09-01T00:00:00Z",
    ending_at="2026-09-08T00:00:00Z",
    group_by=["model"],
)

for row in client.beta.organization.analytics.usage.list(**window):
    print(row.group.model, row.usage.total_tokens)

for row in client.beta.organization.analytics.cost.list(**window):
    print(row.group.model, row.cost.amount)
```

**What carries over.** The arguments stay the same, and dimensions still arrive in `row.group`.

**What you rename.** The method changes from `usage.list` to `cost.list`, and metrics move from `row.usage` to `row.cost`. `row.cost.amount` is a decimal string in cents.

**What you revisit.** The `order_by` values differ. Usage ranks by `total_tokens` unless you choose `output_tokens`, `uncached_input_tokens`, `requests`, or `time`. Cost ranks by `amount` unless you choose `list_amount` or `time`. Only `time` is on both lists, so an `order_by="requests"` argument has no counterpart after the port, and the two loops above may print models in different orders.

**What you gain.** Two dimensions exist on the cost endpoint alone. `cost_type` produces a row for every cost type, and `token_type` splits token cost into a row for every token type. Neither one counts against the five dimensions that `group_by[]` allows, so a query already at five can still add both.

**What to watch.** `limit` ignores those two dimensions. A page can therefore contain more rows than `limit` once you group by either, and any code that sizes a buffer from `limit` needs to change.